Every call from a plant-care app's quick-tip feature began failing with a 400 error on the day a shared helper function was updated. The app's other features, which use Claude Sonnet 4.6, kept working. The quick tips use Claude Haiku 4.5, and the helper now adds this to all Claude API requests:

```
inference_geo: "us"
```

`inference_geo` is the parameter that selects where inference runs, and models earlier than Claude 4.6 don't support it. A request to one of those models that includes the parameter returns a 400 error. Claude Haiku 4.5 is such a model.

The fix is to have the helper omit `inference_geo` for models earlier than Claude 4.6, which always use standard pricing. If quick tips should also run US-only, they need a Claude 4.6 or later model, where `"us"` applies a 1.1x pricing multiplier.